"Evals for AI Agents: How Product Builders Get the Most Out of Every New Model" is a webinar on claude.com, available on demand, from Anthropic's Applied AI team. Its subject is evals, meaning evaluations, of AI agents. The session draws on real examples from startups building on Claude, and its featured speakers are Preston Tuggle and Jimmy Chan, both of Applied AI at Anthropic.